The issuer entry is the block under `auth.issuers` that describes an identity provider in the settings file of a self-hosted Claude Managed Agents server. It enables terminal login, where developers sign in to use the `ant` CLI, once it gains two fields, `login_client_id` and `login_scopes`. They add the application registered in the provider to the entry. The servers must be restarted afterward.

```yaml
auth:
  issuers:
    - name: okta
      issuer_url: https://login.example.com/oauth2/default
      audiences: [api://cma-server]
      roles:
        - group: cma-admins
          role: admin
        - group: "eng-*"
          role: developer
      login_client_id: 0oa1b2c3d4e5f6g7h8i9
      login_scopes: [openid, cma-server.access]
```

These sample `roles` are unsafe with providers such as Google or GitHub Actions, which share one issuer URL among customers.